**The `add_ints` example tool**

`add_ints` is a simple tool for version 1 of the Model Context Protocol (MCP) Python SDK that adds two integers. The decorator supplies the tool's name and description, each parameter carries a pydantic `Field` description, and the function returns the sum. Here `mcp` is a `FastMCP` server object.

```python
@mcp.tool(
    name="add_ints",
    description="Add two integers together",
)
def tool_fn(
    a=Field(description="First number to add"),
    b=Field(description="Second number to add"),
) -> int:
    return a + b
```

The SDK generates the tool schema for Claude from this definition.